Whenever Sofia asks her AI coding assistant for something big, such as adding team accounts to her scheduling app, it begins editing files while she is still working out what she wants. She has resorted to starting every message with "don't write code yet."

Plan mode in Claude Code fits this need, and the Claude Code team at Anthropic recommends starting complex tasks in it. Pressing **Shift+Tab** cycles into plan mode. The idea is to pour effort into the plan so that Claude can one-shot the implementation, meaning complete it in a single pass.

The typical flow has four steps:

1. Enter plan mode.
2. Refine the plan.
3. Switch to auto-accept edits.
4. Let Claude execute.

Sofia settles the design of team accounts during step two, before switching modes for the build.